**Code review: a script that finishes a claude-api eval run**

A developer wrote this ending for an eval made with the claude-api skill's build-eval workflow. The flow, the part of the app under test, is named `ticket-triage`.

```bash
R="<base directory>/shared/evals/report"
node "$R/build-report.mjs" .claude/hillclimb/ticket-triage/
echo "Done. See results.jsonl"
```

**Comment 1: the builder is hard-coded.** The path is right: `<base directory>` stands for the "Base directory for this skill" shown when the skill loads. But the full viewer, `build-report.mjs`, may not be on disk. Test for it and fall back to `build-report-lite.mjs`.

**Comment 2: the message names the wrong file.** `results.jsonl` is raw JSON, an implementation detail. What the workflow delivers is `report.html` in the flow directory, which holds the per-case detail and links every row to its transcript.

The revised version addresses both:

```bash
R="<base directory>/shared/evals/report"
B="$R/build-report.mjs"; [ -f "$B" ] || B="$R/build-report-lite.mjs"
node "$B" .claude/hillclimb/ticket-triage/
echo "Open .claude/hillclimb/ticket-triage/report.html"
```

**Comment 3: a separate check exists for traces.** The author mentioned rebuilding the whole report each time to see whether the runner's traces, its recorded conversations, were well formed. When `build-report.mjs` is available, `build-report.mjs <flow> --check` runs the trace lint and skips rendering. It produces no report, so the build command above still has to run before `report.html` is handed over.